Narration between tool calls changes block type from Claude Opus 5 to Claude Fable 5.2. Claude Opus 5 returns it in `text` blocks. Claude Fable 5.2 returns it in progress-update `thinking` blocks, with no more than one ahead of each tool call. To display it, set `thinking.display`: `"updates"` (in beta) delivers the progress text while reasoning stays hidden, and `"summarized"` delivers both. The interface then renders each non-empty `thinking` block found between `tool_use` blocks.